Simulation files at a wind turbine design firm are huge and already sit on the firm's cluster, so its agent works in a `self_hosted` environment. An engineer wrote the integration from scratch and returns bash output with the same event used for the firm's blade-stress function.

Those are two different events in Claude Managed Agents (beta). In a session with a `self_hosted` environment, the integration is responsible for providing results of the `agent_toolset` tools, and it does so with `user.tool_result`. That event is for `self_hosted` sessions only. The `user.custom_tool_result` event has another job: it answers an `agent.custom_tool_use` call to one of the firm's own tools, such as the blade-stress function.

The engineer can also drop the hand-written part, because the SDK helpers and the CLI provide `agent_toolset` results automatically.